For one sitting of experiments against the Claude API in a single bash shell, a session-only setting of your Developer API key (the secret that lets code call Claude) is enough. This line provides it:

```bash
export ANTHROPIC_API_KEY="sk-ant-..."
```

Do not expect the value to carry over to shells started later. A developer who wants `ANTHROPIC_API_KEY` present each time a shell starts, or who works on Windows, has a separate configuration to do before the Claude SDK and the CLI can find the key there.